**Q: Whenever Claude's reply doesn't match the format my code expects, I just resend the identical request. Is blanket retrying good enough?**

A: Read `stop_reason` in the Claude Messages API response first, because it decides the next step.

* **`max_tokens`:** The response hit your limit and might contain no `text` block. Increase `max_tokens`, then send the request again. Thinking tokens count toward that limit, which matters on a model such as `claude-opus-5-6` that has thinking on by default.
* **`refusal`:** Claude declined to respond. You can retry the request on another model.
* **Anything else**, such as `end_turn`: Send the request again, or report the failure.

Your current approach fits only the last case. The other two call for a change, either a higher limit or a different model.